At worker boot, a troubleshooting chat for 3D-printer owners sends its long repair manual to the Claude API once, so that the first customer isn't left waiting. The first answer is still slow. The boot call was written by hand and leaves out the thinking and effort settings that customer requests carry.

That boot call is a prompt cache pre-warm: a `max_tokens: 0` request that writes the cache at the `cache_control` breakpoint and returns no content. Prompt caching is a prefix match on the rendered prompt, and both thinking and effort are rendered into it. A pre-warm whose settings differ can therefore write an entry that customer traffic never reads, and the write is still charged.

Copy the customer requests' thinking and effort settings into the pre-warm. One exception applies: extended thinking (`thinking.type: "enabled"`) cannot be copied, because `max_tokens: 0` rejects it.